Trying to fetch a plugin from one campus, a university system's administrator identifies the campus by its everyday name and gets a 400 back. She is using a parent-wide key, meaning a `read:org_audit` or `read:compliance_org_data` key created for all of a parent organization's linked organizations, with the Download Plugin Version Archive endpoint of Anthropic's Plugins API for Claude Enterprise.

The optional `organization_id` query parameter selects a child organization, and it takes only two forms: the organization's UUID or its `org_`-prefixed ID. Anything else produces the 400 she saw. A 404 points to a different problem. It comes back when the organization is not a child of the key's parent, or when the Plugins API is not available in that organization.